**Four mistaken assumptions about thinking in long-running Claude agents**

An agent built on the Claude API often runs many turns, calls tools repeatedly and relies on prompt caching. Each assumption below is easy to make in that setting, and each is wrong.

**"Tools and thinking are an either-or choice."** The two work together. A tool loop, in which Claude calls tools and the application supplies the results, does carry specific thinking rules. An agent's author needs to know which blocks must be sent back, how changes during a turn are treated, how tool choice relates to thinking, and where in the loop thinking appears.

**"Every Claude model remembers earlier thinking the same way."** Retention of thinking blocks from previous turns is a per-model matter. An agent that can be pointed at more than one model should have this behavior checked once for each of them.

**"Thinking has nothing to do with context or caching."** It touches both. Thinking counts against the context window, the space available for the conversation, and documented rules describe how it is counted. Some changes also invalidate the prompt cache, which stores prompt content for reuse. An agent that alters its requests as it runs should be checked against the list of invalidating changes.

**"The general thinking rules say everything about extended thinking."** Extended thinking has a dedicated reference. It sets out budget rules and model support, and it has its own treatment of interleaving, turn structure and caching. Caching therefore appears twice: once in the general topic on thinking context and caching, and again among the extended thinking rules. For an agent that uses extended thinking, the second treatment has to be read as well.